Anthropic's single-agent-loop-kit advises putting preconditions inside the tool. If tool B needs tool A's result, B checks for it and returns a message the agent can act on, rather than counting on the agent to remember the order of operations. The kit's example of such a message is: "No return was created. The order was delivered 52 days ago and the window is 30 days."